**Q: I figure the container for the re:Invent 2025 coding agent demo runs on any architecture and any Python 3. Anything stopping that?**

Both parts are mistaken. In Anthropic's riv2025-long-horizon-coding-agent-demo repository, ARM64 is required because AWS Bedrock AgentCore runs on Graviton, and the Dockerfile detects the architecture when it downloads AWS CLI v2. The image is built like this:

```bash
docker build --platform linux/arm64 -t <ECR_URI>:latest .
```

Python 3.12 is pinned in the Dockerfile's base image, and the `match` statement in `src/security.py` needs Python 3.10+ at minimum. As for Node.js, the Dockerfile installs it via apt, which yields an old version from the Debian repos. The `frontend-scaffold-template` uses features compatible with Node 18+.